The brief produced by the estate-and-tax-brief skill, part of Anthropic's Claude for Financial Advisors plugin, is a markdown file with six sections in a fixed order:

1. Executive Summary
2. Since We Last Met
3. Document status
4. Prior-year tax look-back
5. Comparison table
6. Flags

The last of these lists the estate-plan mismatches sorted by priority.